**Predict the result: four upload calls to the Claude Files API in PHP**

Each exercise calls `$client->files->upload()` in the Anthropic PHP SDK, version 0.43.0 or later, where `$client` is the SDK client and no beta header is sent. `FileParam` is the SDK class `Anthropic\Core\FileParam`, which wraps the content of an upload. Decide what each call does before reading the answers.

```php
use Anthropic\Core\FileParam;

// A
$client->files->upload(file: 'upload_me.txt');

// B
$client->files->upload(file: fopen('upload_me.txt', 'r'));

// C
$file = $client->files->upload(
    file: FileParam::fromResource(fopen('upload_me.txt', 'r'), contentType: 'text/plain'),
);

// D
$client->files->upload(
    file: FileParam::fromString($content, 'name.txt', contentType: 'text/plain'),
);
```

**A.** A string is a permitted type for `file:`, but the SDK takes it as the file's contents. It never opens the string as a path, so the text that goes up is the 13 characters `upload_me.txt`, and the data on disk stays unread.

**B.** PHP throws a `TypeError`. The argument has two accepted types, `FileParam` and string, and the bare handle that `fopen()` returns is neither.

**C.** This is the working form for a file on disk. `FileParam::fromResource()` wraps the handle and carries the content type. The object that comes back holds the new file's identifier in `$file->id`.

**D.** This is the working form when the data is already in a variable. `FileParam::fromString()` receives the content first, then a file name, then the named `contentType` argument.

Calls A and B are two ways of mishandling a disk file, and call C corrects both.